**My thinking: a broad description like `Helps with documents` gets an Agent Skill picked in more situations. Good strategy?**

That wording is one of Anthropic's examples of what to avoid, along with `Processes data` and `Does stuff with files`. Claude uses the `description` in `SKILL.md` to choose among potentially 100+ Skills, so it needs enough detail to determine when yours applies. None of those three phrases says which documents, data or files are involved, or which requests should trigger the Skill. Replace it with concrete capabilities plus triggers:

```yaml
description: Extract text and tables from PDF files, fill forms, merge documents. Use when working with PDF files or when the user mentions PDFs, forms, or document extraction.
```